**Do I have to switch on Claude Code's auto memory, or is it already running?**

That depends on where the session runs. Auto memory, where Claude saves its own notes across sessions, is on by default in local sessions. A session in a self-hosted environment runs with it off by default, outside Claude Tag sessions.

To change it, open `/memory` in a session and use the auto memory toggle. The choice is saved as `autoMemoryEnabled` in your user settings at `~/.claude/settings.json`. In a background session, or in a session that another Claude Code session started, the toggle can turn auto memory off but can't turn it back on.